When a cron job for a weather-alert service fails, its log shows a Claude API error in a shape that the on-call developer finds awkward, and he has been cutting it up with `grep`. The Anthropic CLI (`ant`) has two flags for this. `--format-error` and `--transform-error` work like `--format` and `--transform`, but they apply to error responses: the first chooses the output format, and the second applies a GJSON path to pick out fields.

```sh
ant messages create --model claude-opus-5-6 --max-tokens 1024 \
  --message '{role: user, content: "Hello"}' --format-error yaml
```

An error response from this request is printed as YAML. To log a single field, he adds `--transform-error` with a path. In `ant` 2.7.0 or later, `-r` also unquotes a string picked with `--transform-error`.